`RetentionBucketPolicy` is the `AWS::S3::BucketPolicy` resource in Anthropic's Enterprise Frontier Safeguards (EFS) CloudFormation template for a customer-held S3 bucket. It attaches the bucket policy to the bucket resource, `RetentionBucket`. The template sets its `DeletionPolicy` to `RetainExceptOnCreate` and its `UpdateReplacePolicy` to `Retain`, so deleting the stack leaves the policy in place.

```yaml
RetentionBucketPolicy:
  Type: AWS::S3::BucketPolicy
  DeletionPolicy: RetainExceptOnCreate
  UpdateReplacePolicy: Retain
```